**Customer belongs to three Anthropic orgs. Which one gets linked?**

*Do I have to specify their organization when I create the enrollment link on Claude Platform? And can they log in with the account they have in my app?*

The customer makes the choice. After opening the enrollment link, someone who belongs to more than one Anthropic organization picks which one to link the user profile to in the Verification Portal.

Logging in takes an Anthropic account. An existing account for the Claude Console or claude.ai works, and a customer who has neither creates one at the login step. Expect a login prompt even for people already signed in to those products, because the portal keeps its own session, separate from the Claude Console and claude.ai.